**Q: I'm browsing the anthropics/knowledge-work-plugins repository and found something called "watchlist." What does it actually do?**

The watchlist skill belongs to the partner-built Common Room plugin, which connects Claude to Common Room's MCP server for sales workflows. The skill monitors a seller's accounts and champions, and it reports what changed since the last check. The changes it covers are intent and web visits, score jumps, new people engaging, hiring and news, opportunity changes, buyers who left, and champions who joined a new company. After gathering those changes, it ranks which ones need action and hands off the follow-up. Its file is `partner-built/common-room/skills/watchlist/SKILL.md`.